**Q: We run the earnings-reviewer agent as a Cowork plugin, and the Excel tools are connected. I assumed Claude should still use xlsx-author whenever it needs to make a spreadsheet. Is that right?**

No. The xlsx-author skill in Anthropic's financial-services repository says explicitly not to use it in that situation. When the `mcp__office__excel_*` tools are available, which is the case the skill calls Cowork plugin mode, Claude is told to use those tools instead. The reason given is that they drive the user's live workbook and include review checkpoints. The xlsx-author skill writes a separate `.xlsx` file to disk, and it describes itself as "the file-producing fallback for headless runs," meaning managed-agent sessions with no open Office app. In your setup, the live Excel tools take priority.